After a user switches breakout rooms, the example Zoom App in the Zoom plugin for Claude re-initializes its room-specific state for the new room. It first needs that room's UUID, so its `onBreakoutRoomChange` handler asks the Zoom Apps SDK again and stores the answer as `newUUID`. The method it calls is the same one that reports the current room at any point, `zoomSdk.getMeetingUUID()`, normally written `const { meetingUUID } = await zoomSdk.getMeetingUUID()`.

```javascript
zoomSdk.addEventListener('onBreakoutRoomChange', async (event) => {
  // Get new room UUID
  const { meetingUUID: newUUID } = await zoomSdk.getMeetingUUID();
  // Re-initialize room-specific state
  await loadRoomState(newUUID);
});
```